An independent developer has written a careful proposal to change the Model Context Protocol (MCP). A friendly maintainer said it looks great, and she assumes that is enough to get it formally reviewed and probably approved.

Under SEP-3398, the MCP release cycle proposal accepted 2026-10-14, backing has to come from a group. Before formal review, a SEP needs sponsorship from either a Working Group or the Core Maintainer group, and a named representative acts on that group's behalf. Her next step is to win sponsorship from one of those two groups.

She should also keep her expectations straight once she has it. Sponsorship supports bringing the proposal to review and nothing more. Formal acceptance requires a separate decision, so a sponsored SEP is not yet an accepted one.